**Q: How do I initialize the Zoom Apps SDK once it's imported?**

Await `zoomSdk.config()` and pass it an object with two fields: `capabilities`, an array of the SDK capabilities your app requests, and `version`. The npm quick start in the zoom-apps-sdk skill, part of the Zoom plugin for Claude, asks for four capabilities and uses version `'0.16'`:

```javascript
const configResponse = await zoomSdk.config({
  capabilities: [
    'shareApp',
    'getMeetingContext',
    'getUserContext',
    'openUrl'
  ],
  version: '0.16'
});
```

The skill's CDN example makes the same call with three of those capabilities, leaving out `'openUrl'`. Both examples put the call inside try/catch, because `config()` throws an error when the page is not running inside Zoom.